Status codes are not the final word on retries in the Anthropic TypeScript SDK. A 429 or 5xx response from the Claude API is on the list of errors retried by default, but a response header can overrule the status in either direction. That header is `x-should-retry`, and its value is `true` or `false`. The length of the pause before the next attempt can come from the response too, through `retry-after`. The SDK's other way of spacing attempts is a short exponential backoff.